Setting up a project, applying Aura theming, working on visual design, laying out forms and writing browserless UI tests are five jobs that come up in Vaadin application development. Each one has a matching skill in a single Claude marketplace plugin, according to that plugin's listing. The plugin that includes these skills is called Vaadin, and it is built for developing Vaadin applications.